Before recommending a tool to his deal team, an operations manager at an investment bank wants an inventory of what comes in the package, so he can match each piece to a task the team already does.

The marketplace listing for the Pitch Agent plugin for Claude names seven components under "What's included":

- `3-statement-model` fills out Income Statement, Balance Sheet and Cash Flow Statement templates.
- `audit-xls` audits spreadsheets for formula accuracy and errors.
- `comps-analysis` builds comparable company analyses.
- `dcf-model` creates Discounted Cash Flow models for equity valuation.
- `deck-refresh` updates a presentation with new numbers.
- `ib-check-deck` checks the quality of investment banking presentations.
- `pitch-agent` is the end-to-end investment banking pitch agent.

He can therefore map three components to modeling and valuation, one to spreadsheet review, two to presentations, and one to the end-to-end pitch.